`null` combined with a complete `required` list is the pattern that avoids lost values in structured outputs on Claude 5.5 and earlier models, including Claude Mythos Preview. These models can skip an optional property listed before a required one, so the schema marks every property required and lets uncertain ones be `null`:

```json
{
  "type": "object",
  "properties": {
    "notes": { "type": ["string", "null"] },
    "name": { "type": "string" }
  },
  "required": ["notes", "name"],
  "additionalProperties": false
}
```

The pattern has a price. Every property that allows `null` counts toward the limit of 16 union-type parameters (those using `anyOf` or type arrays) per request.